One agent can have many idle sessions, and resetting their idle time by hand on a self-hosted Claude Managed Agents server means one request each. A loop in the Python SDK, executed by an administrator, sends them all. For a paused agent, it belongs after the status reaches `paused` and right ahead of the unpause. Point the client at your own server (`$ANTHROPIC_BASE_URL`) rather than `https://api.anthropic.com`.

```python
client = Anthropic()

idle_sessions = client.beta.sessions.list(
    agent_id="agent_local_011CYm1BLqPXpQRk5khsSXrs", statuses=["idle"]
)
for session in idle_sessions:
    print(session.id, client.beta.sessions.update(session.id).updated_at)
```

Each line of output pairs a session ID with `updated_at`, returned by the no-change `client.beta.sessions.update(session.id)` call.